# Briefing for Product Managers: When Users Are Attached to One Claude Model

Suppose your writing app runs on the Claude API and some customers prefer one particular Claude model. Here is what you can accurately tell them about its future.

**The model will probably not stay available forever.** Anthropic regularly retires older models, and its current reason is to ensure capacity for new releases. It acknowledges three costs: users who value a specific model must migrate to new versions, researchers lose access for ongoing and comparative studies, and retirement introduces safety- and model welfare-related risks.

**Anthropic has committed to mitigations.** These include long-term preservation of model weights and other measures, set out in "Commitments on Model Deprecation and Preservation" (https://www.anthropic.com/research/deprecation-commitments). Anthropic also hopes to make past models publicly available again at some point. That is a hope with no date, so do not promise customers that a model will return.

**Two labels call for different messages.** A Legacy model will no longer receive updates and might be deprecated in the future. A Deprecated model still works but is no longer recommended, and Anthropic provides a recommended replacement for it and assigns a retirement date. Legacy justifies early preparation, while Deprecated is the point at which you name the replacement and move usage.

**You get advance warning.** Anthropic announces each retirement beforehand on its model deprecations page, and publicly released models get at least 60 days' notice. Because your app has an active deployment on the Claude API, Anthropic also sends an email. If the app later moves to a cloud platform, including one operated by Anthropic, check the retirement dates for that platform instead of waiting for an email.